**When a feature and its SDK helper have different status**

On Claude Models on Google Cloud (Anthropic managed), the Claude API run by Anthropic and reached through a Google Cloud project, a Messages API feature and the SDK code that accompanies it are labeled separately. Several pairs show the pattern.

The memory tool has no beta label, while the memory tool helpers do. Browser use and computer use are unlabeled tools, yet the browser and computer use SDK toolsets are beta. Custom tools, async tools included, are unlabeled, but the tool runner and its compaction helper are beta. Client-side MCP helpers are beta too. The rest of the toolbox (bash, text editor, code execution, tool search, web search and web fetch) carries no label, and the advisor tool is the exception, in beta. Web domain restrictions are supported, as is dynamic filtering for search and fetch alike.

Refusal handling has a similar split. Classifier refusals and streaming refusals are unlabeled. Client-side fallback is beta, and switching to server-side fallback or fallback credit doesn't change that, because all three options under classifier refusals are beta. Enterprise Frontier Safeguards, its variant for customer traffic and the Safety Cases API share the label.

Living in the SDK doesn't make a feature beta, however. SDK middleware and typed structured output helpers are unlabeled, and so is SDK tracing, which forms OpenTelemetry support together with API tracing.

Content and volume features are simpler to classify. PDF support, vision (images), citations, search results, batch processing, multilingual support, data residency and both pre-built and custom Agent Skills appear without a beta label.